The AI Fluency framework and courseware from Anthropic are freely available, and organizations building Claude training can use them to ground it in research. Two related resources keep that grounding current. The AI Fluency Index, which studies how people get better at working with Claude, tracks fluency patterns monthly. The AI Fluency newsletter notifies people who sign up about new research on AI fluency.